Two velocity windows, 7 days and 28 days, and a reorder sized for 60 days with dollar costs are the core numbers in a reorder plan from Anthropic's Small Business plugin. They arrive with conservative stockout dates and a separate list of slow movers, all worked out from sales history and on-hand stock taken from Shopify, Square, NetSuite or a CSV. Claude is told to leave every calculation, including distortion handling, lead-time comparison and seasonality, to the `inventory-planner` skill, which is called in Step 1 of the `restock` skill.